The ramp skill in Anthropic's legal-clinic plugin (anthropics/claude-for-legal) opens its student onboarding with a scripted caution: "everything I generate is a starting point, not a final answer. You do the analysis." The script goes on to say that the professor reviews the student's work according to the clinic's supervision style. The tool's share is the formatting and the first draft, so that the student's time goes to the lawyering and not, in the script's words, to writing "Dear Judge" for the twentieth time.